**Does a request fit the Qrp plugin? Questions to check**

These questions help match a task to Qrp, a plugin in the Claude marketplace, based on what its listing says about it.

*Is the request about post-quantum readiness, a cryptographic inventory or a CBOM?* The listing names these topics among the occasions for using pqc-scan, one of the two components that come with the plugin. A CBOM is a cryptographic bill of materials, meaning a record of the cryptography in use in some software.

*Is the goal to find cryptography that is vulnerable to quantum computing?* By the listing's account, pqc-scan inventories the cryptography in a codebase that a quantum computer would break, which is the subject such a request is after.

*Does it matter to know what was missed?* Besides building the inventory, pqc-scan reports what the scan could not read. The listing describes the plugin more broadly as carrying verifiable coverage and its own limits inside the CBOM, so the output is meant to show how far the inventory reaches.

*Where will the work run?* The other included component, also named Qrp, runs on the user's computer, and the listing calls the whole plugin a local cryptographic inventory.

*Who is going to use it?* The listing names two audiences, developers and AI agents.

When the answers line up, the plugin's page is claude.com/marketplace/plugins/qrp, where the Qrp listing offers an "Add to Claude" link.